**Choosing between pairing a whole Grid and a single workspace**

On Slack Enterprise Grid, an admin can link either all of the not-yet-paired workspaces or just one workspace to a Claude organization, and Claude Tag issues a code for each choice in a single reply. That reply comes when a Slack Org Owner or Org Admin posts `@Claude connect` alone in a channel of any Grid workspace. To cover only the workspace where it was posted, use the code starting with `workspace_`. To cover every workspace lacking its own pairing, use the one starting with `enterprise_`.